An elevator-maintenance company wants Claude Opus 5.5 to prioritize fault reports in one continuous session. A spreadsheet multiplied every resent token by the $4 USD per million input price, and the project looks unaffordable.

That estimate leaves out prompt caching. On the Claude API, a repeated prompt prefix can be written once ($5 USD per million tokens for the 5-minute cache on Claude Opus 5.5) and then read at $0.20 USD per million.

Anthropic re-priced three recorded Claude Opus 5.5 triage sessions from September 2026, run at the default effort, `medium`, with the 5-minute cache and no pauses. They averaged $1.02 USD each, against $6.93 USD with every input token at the input price. That is an 85% saving, a factor of 6.8. Redo the spreadsheet with separate write and read lines, keeping in mind that the result assumes no pauses between turns.